A request from Claude to create a script with `cat > fetch_joke.py` relies on redirection, and a command like `ls && pwd` relies on chaining. Both are refused by this Python check on the tokens after the first, as is a pipe with spaces around it:

```python
if token in SHELL_OPERATORS or token.startswith(("$", "`")):
    return False, f"Shell operator '{token}' is not allowed"
```

`SHELL_OPERATORS` includes `&&`, `|` and `>`. Whether your Claude API bash tool integration should permit them is up to your application. The lines come from Anthropic's example `validate_command`, which, left unchanged, blocks patterns its other bash examples use.